**`system_prompt_addendum` appears in two different Claude Tag event types. Same thing?**

It means changed instructions in both, but on different objects. In Activity Feed event names, an agent is a Slack channel or workspace, and a proxy profile is a Claude Tag Bundle.

- In the `updated_fields` of `ccr_agent_updated`, it marks a change to the `instructions` setting of a channel or workspace.
- In the `updated_fields` of `ccr_agent_proxy_profile_updated`, it marks a change to a Bundle's instructions.

Branch on the event type before labeling the change. The Bundle event reports that the instructions changed and doesn't include their text. The Claude Tag API is in beta and available only to Claude Enterprise organizations.